**`IZoomSDKAudioRawDataDelegate` in a transcription bot**

`IZoomSDKAudioRawDataDelegate` is the class that a Zoom Meeting SDK Linux transcription bot subclasses to receive audio. In the Zoom plugin's guide, the subclass overrides `onMixedAudioRawDataReceived(AudioRawData* data)` and forwards the PCM data, read with `data->GetBuffer()` and `data->GetBufferLen()`, to the transcription service. The bot registers an instance by passing it to `subscribe` on the helper returned by `GetAudioRawdataHelper()`.

```cpp
class TranscriptionAudioDelegate : public IZoomSDKAudioRawDataDelegate {
    void onMixedAudioRawDataReceived(AudioRawData* data) override {
        // Send PCM data to transcription service
        sendToTranscriptionAPI(data->GetBuffer(), data->GetBufferLen());
    }
};

auto* audio_helper = GetAudioRawdataHelper();
audio_helper->subscribe(new TranscriptionAudioDelegate());
```